To ask Claude about one particular Drive file in a chat, start with the **+** button at the message box's lower left. The path from there depends on the menu shown. With a **Connectors** row, the option is under it. Without one, look under **Plugins** and then **Files**, where it may or may not be listed. Either way the option is called **Add from Google Drive**. The file can be chosen from the list or found by name, and **Search plugins** in the **Plugins** list takes the name if no search box appears.